A new communications coordinator at a furniture maker suspects that the real decisions about how the company sounds were made in chat, but the workspace is large and she doesn't know where to begin.

The search-strategies reference for the discover-brand skill, part of Tribe AI's Brand Voice plugin for Claude Cowork, gives a starting point for Slack. It advises searching the #brand and #marketing channels first, since they are the most likely to contain brand discussions. It then points to pinned messages, because teams often pin brand guidelines and decisions there. It also recommends finding brand discussion threads, which supply context on how the brand evolved. For the coordinator, that means two channels to open first, their pins to read, and threads that help explain how the current voice came about.